The PubMed plugin, a Claude marketplace listing for searching biomedical literature and research articles, includes exactly one connector. That connector carries the same name as the plugin, PubMed, and it connects to pubmed.mcp.claude.com. On the plugin's page it appears under the heading "What’s included", where the count is shown as "Connectors (1)".